Five is the team-size limit for free use of the Ambiguous workspace. A team no larger than that gets the full set of 17 productivity apps at no cost, not a subset of them. The condition and the offer are both stated on the Claude marketplace page for the Ambiguous plugin, which describes the product as a workspace built for human-AI collaboration.